The tiered token bucket that runs inside an authless MCP server is only a per-replica backstop: it limits traffic for one running copy of the server. The abuse-protection reference of the `build-mcp-app` skill, in Anthropic's `mcp-server-dev` plugin, says that enforcement across replicas belongs at the edge, and names Cloudflare and Cloud Armor as examples. Placing it there keeps the server's containers stateless.